**Q: What counts as a "real and specific" problem in Anthropic's Founder's Playbook?**

The guide ties the phrase to four things a founder must be able to name: exactly who experiences the problem, how often they encounter it, how severely it affects them, and what they currently do about it. In Anthropic's Founder's Playbook for AI-native startups, "Is the problem real and specific?" is the first of three questions a founder must answer yes to before leaving the Idea stage, the research and validation phase that comes before building. A yes on that question requires all four details.